**Why an error on the Claude for M365 sign-in page reports more**

An error on the sign-in page produces a fuller report than one that happens later, when Claude for M365 runs against a third-party platform such as an organization's own cloud. Before the user's sign-in has loaded, the report includes the user agent string, visited add-in pages, contacted hosts, and extra failure details. Afterward it shrinks to six items: error type, code location, add-in version, Office app with platform and version, sign-in type, and the failed built-in tool's name. Both forms are the add-in's Sentry error reports for third-party platform deployments.